The amendment-history skill in the commercial-legal plugin of Anthropic's claude-for-legal repository does not determine which document controls when a base agreement and an amendment conflict. It regards that as a legal interpretation question, so it flags the conflict and routes it to Legal. Ambiguous amendment language is handled with similar restraint: the skill does not infer what the wording means, but quotes it exactly and flags the ambiguity for Legal.